Whether a Claude Code Discord bot works only in direct messages or also in server channels depends on one object in its config. Leaving that object empty keeps the bot DM-only. Adding an entry keyed by a channel's numeric snowflake ID, such as `846209781206941736`, makes the bot active in that guild channel. The Discord plugin in anthropics/claude-plugins-official calls this object `groups` and stores it in `~/.claude/channels/discord/access.json`. The skill command below adds an entry to it:

```
/discord:access group add 846209781206941736
```